# Oral exam: updating a multiagent agent

*Subject: Claude Managed Agents (beta), updates that leave `multiagent.type` at `"multiagent_20261001"`, a type not available on Amazon Bedrock. The block's settings are `workflows` (background programs that run many agents), `subagents` (delegation) and `advisor`.*

**Examiner:** An update mentions only `workflows`. What happens to `subagents`?

**Candidate:** Nothing. An omitted setting or field retains its stored value.

**Examiner:** The stored `subagents.predefined_agents` has three agents. You want a fourth.

**Candidate:** I send all four, because a list that is sent replaces the stored one. Every object in my update needs its `type`, and an entry looks like `{"type": "agent", "id": "agent_01J8XkN5uT3vHpLqRfWdY2"}`.

**Examiner:** How long may the list get, and who is barred?

**Candidate:** It takes up to 20 agents, and `workflows.predefined_agents` takes up to 20 of its own. Another agent that has `multiagent` set can go in neither. The agent may name itself with `{"type": "self"}`, and reading it back shows its own `id` and `version`.

**Examiner:** A colleague sends `"subagents": null` to stop delegation.

**Candidate:** Delegation ends up on. A `null` applies the default to the setting and to everything inside it, whatever was stored, and the default for `subagents` is enabled. `workflows` behaves identically.

**Examiner:** Then what stops it?

**Candidate:** Sending `{"type": "disabled"}`, which lasts until some update turns the setting on again.

**Examiner:** Later you send `"subagents": {"type": "enabled"}` alone. Is that merged with what was stored?

**Candidate:** No. Its `type` differs from the stored `disabled`, so the setting is replaced, and any field I left out takes its default. To have particular agents listed, I include `predefined_agents` in that update.